**Catching a 429, a whole range or an unlisted status in Rust**

For a 429 from the Claude API, a Rust program guards its arm with `if error.kind() == ApiErrorKind::RateLimit`. Whole ranges use `if error.is_client_error()` (4xx) or `if error.is_server_error()` (5xx). One specific cause needs a guard like `if error.error_code() == Some(&ErrorCode::EnforcedSpendLimitReached)`, and `error.status()` serves statuses that `ApiErrorKind` doesn't list. Each guard attaches to the same pattern, `CallError::Api(error)`, which unguarded accepts any error response.

```rust
match err {
    CallError::Api(error) if error.is_server_error() => { /* 500, 504, 529 */ }
    CallError::Api(error) => { /* remaining responses */ }
    _ => {}
}
```